A fullscreen request that comes from a click or key press inside an MCP App, an interactive interface in a Claude conversation, doesn't always go straight to full screen. Where Claude has a side panel, the area beside the conversation on web and desktop, the request opens that panel, and users continue to full screen from it. Where no side panel is available, the request opens the app full screen, provided Claude offers that mode.